# Briefing for Reviewing Partners: Where brief-section-drafter Stops

**Subject:** the brief-section-drafter skill in the litigation-legal plugin of Anthropic's claude-for-legal repository, which instructs Claude to draft a section of a brief in house style and in line with the case theory.

**What arrives is a draft.** The skill says plainly that it does not produce a final brief. It states that every citation needs verification and that every argument needs a partner's eyes. Inline markers such as `[VERIFY: specific factual assertion]` show where checking remains, and the skill treats a draft with unresolved markers as not final.

**Strategy stays with the partner.** Deciding strategy is on the skill's list of things it does not do. Where an issue can be argued in two ways, Claude is instructed to flag both and leave the selection to the partner.

**The opposing case should appear on the page.** In an argument section, the skill directs Claude to address the strongest counterargument available to the other side instead of avoiding it. Its stated reason is that a judge does not trust a brief that passes over the obvious counter. A partner reading the draft can check whether that counterargument is there and whether the answer to it holds.

**Nothing is filed by the skill.** The last item on its list of things it does not do reads "File anything. Ever." The note that the skill prepares for the reviewing attorney adds that a licensed attorney reviews, edits and takes professional responsibility before the section goes on the docket.